**Q: A colleague told me that tool use is the only way the Claude Cookbook shows to get parseable JSON back from Claude. True?**

A: Not true. The Claude Cookbook has 2024 recipes for two different approaches, both by Alex Albert. The tool-based one is "Extracting structured JSON using Claude and tool use" from April 2024, which uses Claude's tool use capabilities to extract structured JSON data from various inputs.

The other relies on the prompt. "Prompting Claude for 'JSON mode'", from March 2024, gets reliable JSON output through effective prompting techniques, without constrained sampling (restricting which tokens the model can generate). So you can extract JSON through a tool, or ask for it with a well-built prompt.